A warehouse app uses an agent on Claude Managed Agents (beta) to reconcile stock counts, and the agent calls the developer's own inventory lookup. The lookup finishes, the app sends its answer back without any error, and then nothing happens: the agent produces no reply.

If the session went idle with a `stop_reason` of `budget_reached`, the silence is expected. A session budget caps a session's spend at public list rates, and a session at its cap accepts only events that settle work in progress. `user.tool_result` and `user.custom_tool_result` are two such events. The platform records the lookup's result but makes no new model request because of it, so the session remains paused at its budget.

The result is already stored. To get the reconciliation moving, the developer updates the session to change or remove its budget, which resumes the paused work.